Two administrators at a logistics company compare their Claude desktop setups. Omar typed a model name into his; Beth left that part blank. They wonder which of them made a mistake.

Possibly neither. Both use Claude Desktop on 3P (19.9903.0 or later) with Claude Models on Google Cloud (Anthropic managed), the Anthropic-operated Claude API billed through Google Cloud, and the need for a model list depends on **Credential kind**.

Omar distributes a credentials file, so his kind is **Cloud vendor profile**. That kind, which also covers gcloud sign-in, and **Interactive sign-in**, which is in-app Google sign-in (19.28495.1 or later), both require at least one full model ID under **Models**. The matching configuration key is `inferenceModels`. Beth uses **Helper script**, where Claude Desktop finds the models and no list is needed. The IDs match the Claude API's, for example `claude-sonnet-5-5`.